The Floot plugin works in three places: Claude, Claude Code and Cowork. Floot is listed in the Claude marketplace as a plugin for building and hosting websites and mobile apps with the user's own Claude subscription. Its listing states the compatibility in one sentence: "Works in Claude, Claude Code and Cowork."